**Claude Tag's emoji reaction to an @-mention**

Claude Tag acknowledges an @-mention in a channel by reacting to the message with an emoji within a few seconds. The reaction shows that Claude picked the message up. The message itself goes to the channel's own session, which is the session Claude works from at the channel's top level. Any answer comes afterward, in a thread under the message.